An application with many rarely used tools can let tool search decide when each one is loaded. Such a tool stays out of the initial system prompt, and the Claude API loads its definition once tool search returns a `tool_reference` that points to it. A prompt-cache breakpoint (`cache_control`) can't be placed on that same tool, and the wait tool isn't eligible at all. The behavior is switched on in the tool's definition with `defer_loading`:

```json
"defer_loading": true
```